Wen, a QA tester, copies a working chat request out of the browser's network tab and replays it from the terminal to build a smoke test. The assistant's turn comes back empty. The app under test is the Chat SDK × Claude Managed Agents quickstart, whose page posts messages to `/api/chat`.

Vercel's Chat SDK, the chat layer in this app, dedupes processed message IDs through its state adapter, the component that holds its internal bookkeeping such as dedup records and locks. A request replayed with `curl` carries a message `id` that was already processed, so the result is an empty assistant turn.

Wen's script needs to mint a new message `id` for every request. The browser page avoids the problem because `useChat`, which it uses to send messages, always mints a new one.